**I'm curious what Sett was actually looking for in a model. Was it mostly about strong logical reasoning for code?**

Logic alone was not the requirement, according to Yoni Blumenfeld, CTO and Co-Founder at Sett. In Anthropic's case study he said: "We needed a model that could go beyond pure logic to understand abstract concepts like 'taste' and create an end product that is genuinely attractive and fun for users." Sett makes playable ads, the interactive mini-games used to acquire users for mobile games. The case study counts creative coding that understands abstract concepts like "taste" and user appeal among the things Sett achieved with Claude.